`data_residency` is the optional data residency configuration of the `anthropic_beta_workspace` resource in the Anthropic Terraform provider (public beta). When the argument is omitted, three defaults apply: `workspace_geo: "us"`, `allowed_inference_geos: "unrestricted"` and `default_inference_geo: "global"`. Removing `data_residency` from the configuration at a later point does not restore those defaults, because the workspace keeps its current value.